**Questions and answers: code quality in Medgate's Claude Code pilot**

*Why does reliability matter so much at Medgate?*
As one of the largest telemedicine providers in Europe, Medgate links 2.5 million patients in Switzerland and Germany with doctors remotely, using mobile apps, phone consultations and healthcare system integrations. In peak winter periods the load is approximately 3,000 consultations daily. Anthropic's case study says this infrastructure "has to work every time."

*What rule governed merges during the pilot?*
OWT, Medgate's consulting partner, made AI-enhanced review mandatory for all pull requests (PRs, proposed code changes) in the pilot projects before merging. The reasoning was that faster AI code generation shifts the bottleneck to review and testing.

*What did Claude Code check in each PR?*
It looked at four concerns: data privacy compliance, medical device regulations, security vulnerabilities and code quality. The case study reports that potential issues such as data protection violations and performance problems were caught before reaching production.

*How did testing change?*
By the case study's figures, writing test cases became 80% faster, while refactoring tests improved by 70%, API testing by 50% and UI testing by 30%. It credits this with ensuring that test coverage met medical device standards with less manual effort. Refactoring cycles shrank from days to hours.

*What was said about the generated code itself?*
One senior developer said that Claude Code generates compliant code, handles validation of medical data, and suggests appropriate error handling for patient-critical scenarios.